Legacy zero data retention (Legacy ZDR) status for a Claude API organization is confirmed in one of two ways: by reading the organization's contract terms or by contacting its Anthropic account representative. That representative also handles a related matter. When data has been stored by a feature that is not ZDR eligible, such as the Files API or the Batch API, the account representative is the person to discuss deletion options with.